Turning off the console of a self-hosted Claude Managed Agents server has a narrow effect. The console is the webpage where people create agents and run sessions in a browser, and once it is off, the server no longer serves that page. Nothing is stopped on the agent side: agents and sessions continue to work through the API, so applications that call the server carry on.